A web developer at a city licensing office tried four mockups of a permit page before the team picked one. The three rejected versions keep getting in his way when he looks for the winner, and he wants them gone.

He made them with Design and Slides in Claude Desktop for Claude for Government, so he deletes them from the **Artifacts** page, which lists his designs and decks:

1. Click **Artifacts** in the sidebar.
2. Open the menu on the design he no longer wants.
3. Select **Delete**.
4. Confirm.

He repeats this for each rejected mockup, and the steps are the same for a slide deck. Designs and decks are kept only on his computer, so he can export a version first if he might want it later. Design and Slides are in beta, need Claude Desktop 6.6395.0 or later, and are turned on by administrators.